Most of what Amara, a customer support manager, writes in Slack is a reply to someone else: "agreed, go with the second option" or "I'll take that one." Read alone, those lines say little about what she actually did, and she worries that a summary of her day would be vague or wrong. The `standup` command in the partner-built Slack plugin from anthropics/knowledge-work-plugins addresses this directly.

For messages that sit in threads, the command tells Claude to use `slack_read_thread` to get the full context, so that it can accurately describe what the user contributed. This follows the search with `slack_search_public` and the sorting of messages into themes. With the surrounding thread in view, Amara's short reply can be described in terms of the decision or task it was about.